Output comparison mode is a feature of Anthropic's Developer Console, added on July 9, 2024. It places the outputs from different prompts side by side. A developer who has two candidate prompts for a Claude API application can use this mode to read what each one produced, one next to the other.